Four agents share the work in a comic-book studio's pipeline: one each for script checks, lettering notes, color references and print specs. The developer can see the total bill but not which line of work is swelling its context.

The Console session viewer for Claude Managed Agents breaks multiagent sessions down by thread. Developers and Admins, the only roles with access, reach it through **Managed Agents** -> **Sessions** in the Console sidebar. Its timeline minimap draws one lane per thread.

For numbers, he presses `d` to toggle the Inspector side panel and opens the **Threads** tab. It gives status, context size and cost for each thread. It also charts context size for the current thread only, so to see the lettering thread's curve he switches to that thread from the same tab.